Late on a Friday, a brand manager at a cosmetics firm skims the background memo on an infringer, types "ok" and waits for the demand letter. The cease-desist skill in the ip-legal plugin, from Anthropic's claude-for-legal repository, tells Claude not to accept that as sign-off.

In send mode, the skill requires the user to engage with the counterparty diligence block, the in-chat memo about the recipient, before moving to Step 6 (Draft). It treats a blank "ok" as worse than no confirmation. Claude is instructed to push back with this question: "Before I draft — anything in the diligence that changes the calculus? Size, prior litigation, their counsel, relationship?" The check exists because each cease-and-desist letter carries exposure tied to who receives it. To move on, she needs to respond to what the memo found.